**Questions from a data team about notebooks and `anthropic` Python SDK 1.x**

*Do notebooks count when a project moves from 0.x to 1.x?*
Yes, if they are inside the scope of the upgrade. Notebooks, docs and README snippets are edited along with SDK call sites and tests.

*Can an `.ipynb` file be searched as text?*
It can. A notebook is JSON, and a text search matches inside the cell source strings. Those strings are what you edit, including any `%pip install` line, and the file must remain valid JSON, so quotes inside a string stay escaped:

```json
"source": ["%pip install \"anthropic>=1,<2\"\n"]
```

*An old notebook builds prompts with `HUMAN_PROMPT` and `AI_PROMPT`. Is it affected?*
It is. Those names belong to the Text Completions API, which was removed from the Python SDK in 1.x. Searching for `completions.create` and `max_tokens_to_sample` finds the other traces of it.

*We have hundreds of matches for `temperature`. Do they all change?*
No. SDK 1.x removed the sampling parameters `temperature`, `top_p` and `top_k`, but a match counts only when its value feeds an Anthropic SDK call. A column of sensor temperatures is an unrelated use of the name and is left alone, as are `urllib.parse` or a pydantic `.parse_obj` that turn up in a search for parsing calls. Check quoted dict keys such as `"top_k"` as well as keyword arguments.

*Which dependency lines outside the notebooks need review?*
Review the `anthropic` entries in manifests and lockfiles, and any entry spelled `httpx-aiohttp` or `httpx_aiohttp`. Copies of packages in a virtualenv or a vendored directory are never edited.